**True or false: five claims about MCP tunnels and forward proxies in Claude Enterprise**

Each claim concerns an MCP tunnel stack whose setup component and tunnel client connect to Anthropic through a network's HTTP forward proxy.

**1. "The value of `HTTPS_PROXY` should begin with `https://`."** False. The address starts with `http://`, as in `http://proxy.example.corp:3128`. Don't set `HTTP_PROXY`. You can also do without `NO_PROXY`, since connections to Anthropic are the only ones that use the forward proxy.

**2. "A proxy that doesn't intercept TLS means a shorter procedure."** True. You set the proxy's address, configure the proxy and continue the deployment, and nothing more.

**3. "TLS inspection exposes MCP requests and responses to the forward proxy."** False. Inside the inspected connection runs a second TLS session, between Anthropic and the stack's own proxy, `mcp-proxy`, and the MCP traffic stays within it.

**4. "Since MCP traffic is unreadable, inspection gives the proxy nothing sensitive."** False. An intercepting proxy can read any setup token, and that token lets its holder add or revoke a certificate authority (CA) on the tunnel. A proxy that inspects all connections reads the connect token and your tunnel hostnames as well. Holding both tokens is enough to impersonate the stack's proxy, so revoke the setup token after setup.

**5. "Inspecting all connections is a safe default."** False. Choose it only when you trust the forward proxy with both tokens. It requires WebSocket settings on the proxy. Once the tunnel client's image trusts the proxy's CA, the proxy can also send its own requests to your MCP servers, so each server should require OAuth.